**The `signals` object**

`signals` is the object inside a Claude Code plugin's `relevance` block, in `marketplace.json`, that holds the matchers deciding when the plugin is relevant to a session. It accepts five fields: `cwd` for the working directory, `cli` for command names, `hosts` for hostnames in URLs, `filesRead` for file paths, and `manifestDeps` for dependencies in package manifests. Claude Code suggests the plugin only if at least one signal is set, so a `relevance` block containing just a `topic` yields no suggestion.